Each evening, a bike-share operator's agent works out how vans should redistribute bikes between stations. Dispatchers want to see the strategy that a stronger model suggested, and the developer intends to shorten that text before saving the conversation.

Showing the strategy is possible with the advisor tool, a Messages API beta (header `advisor-tool-2026-03-01`) that lets an executor model consult a higher-intelligence advisor model. When the advisor is `claude-opus-4-8`, the result is plaintext:

```json
{
  "type": "advisor_tool_result",
  "tool_use_id": "srvtoolu_abc123",
  "content": {
    "type": "advisor_result",
    "text": "Refill the stations near the rail terminus first, then..."
  }
}
```

The application reads the guidance from `content.text` and can display it. The shortening should happen only on a display copy. In later requests the block goes back unmodified, the same rule that applies to the encrypted `advisor_redacted_result` variant, which advisors such as Claude Opus 5.6 return.